A research assistant in a biology lab repeated the same search through project files every week, and wanted a shortcut in Claude Code that she could type herself, with a file name after it.

What she wanted is a user-invoked skill, which runs as the slash command `/skill-name`. The example-plugin README in Anthropic's claude-plugins-official repository shows the YAML frontmatter for its `SKILL.md`:

```yaml
---
name: skill-name
description: Short description for /help
argument-hint: <arg1> [optional-arg]
allowed-tools: [Read, Glob, Grep]
---
```

Here `name` gives the skill its name, which matches the command she types. The `description` is a short line meant for `/help`. `argument-hint` shows the arguments, in the template `<arg1> [optional-arg]`, and `allowed-tools` lists tools, in the template `[Read, Glob, Grep]`. She copied the block into a new subdirectory under `skills/` and replaced the placeholder name, description and hint with her own.